**Identity and control in scheduled runs**

Nobody is signed in at the moment a timer fires, yet an agent session still needs some level of access. Self-hosted Claude Managed Agents settles this when a scheduled deployment (an agent set to run at fixed times) is created: the credential used at creation determines what every later run can reach.

Two credentials are possible. With a person's sign-in, runs act as that person and carry the default access of the `user` role. Being an administrator doesn't raise this. The limit shows up late: if the runs depend on a subagent, skill or memory store that belongs to someone else, the server saves the deployment and then refuses each run. A successful save therefore proves nothing about whether runs will start.

With the server API key, runs have an administrator's access. Replacing the key later doesn't end them.

Control over a deployment follows a separate rule. The creator alone may update it, unpause it or trigger a manual run. Administrators may read, pause or archive deployments belonging to anyone. An administrator who pauses a colleague's schedule should remember that only the colleague can unpause it.

The link to the creator also outlasts the creator's standing. After a person leaves or loses their role, their deployments go on starting sessions in their name. Ending those runs for good is an administrator's job: find the person's subject in the identity provider (the `sub` claim, unless `subject_claim` is set to a different one), list the deployments created by that subject, confirm that every result shows the person as creator, and archive each one.